**Q: What does `mode: "best_effort"` mean on the retries that Claude's refusal fallback middleware sends?**

A: It's the mode used for the credit token. When a refusal comes with a credit token, which depends on the `fallback-credit-2026-07-01` beta being sent, the client-side refusal fallback middleware (beta) passes that token along on its retry to the fallback model with `mode: "best_effort"`. The effect is that a token that fails doesn't make the retry fail. This covers the token only. A retry can still return an error for another reason, such as the 400 error from an effort level or `speed` that the fallback model doesn't support.